**Onboarding bot: what call brings a person into the org when all I have is an email?**

*Python, Claude Platform. They're not a member yet, so there's nothing for me to update.*

Create an invite. Invites are part of the Admin API, the organization-management API under `https://api.anthropic.com/v1/organizations/*`. In the Python SDK you pass the person's email address and a role:

```python
client.beta.organization.invites.create(email="user@example.com", role="developer")
```

This example invites `user@example.com` with the `developer` role. The default client reads its credential from the environment, for example an Admin API key (`sk-ant-admin...`) in `ANTHROPIC_API_KEY`. The `client.beta.organization` accessor ships in SDK releases from August 26, 2026 on.